"The link won't open for me." A workplace administrator hears this from a sales rep who tried to view an interactive pricing calculator that a coworker built as an artifact in Claude. The rep cannot remember which version it was or what the error said.

The administrator can look it up in the Compliance API. `GET /v1/compliance/activities` returns a `claude_artifact_access_failed` activity (`ClaudeArtifactAccessFailed`) when an attempt to access an artifact failed.

```
GET /v1/compliance/activities?activity_types[]=claude_artifact_access_failed
```

Three optional fields help. `claude_artifact_id` identifies the artifact, when known. `claude_artifact_version_id` names the version the user attempted to access, when known. `reason` gives the reason access was denied, when it was recorded. Any of the three can be missing or null, so a particular record may show the failure without explaining it.